`02_programmatic_tools.py` is the Building blocks program in `anthropics/cwc-workshops` that demonstrates programmatic tool calling. Claude writes one piece of Python that calls the sample tool `vehicle_route_get` forty times from the sandbox, and the last line of output gives the tool-call and request counts. The suggested edit is:

```python
FROM_CODE = False
```

With that setting the answer stays the same, but all forty results land in the context.